A user in "Skip all approvals" mode can still get questions about websites when a Claude Desktop task uses Claude in Chrome. Those questions stop only when two conditions hold together: the model supports Auto mode, and `autoModeEnabled` is `true`. The mode reached Claude in Chrome in tasks with v20.10192.0 on 2026-12-29. It is allowed by a boolean that first shipped on 2026-12-24 in v20.3155.1, written as `workspace.skipApprovalsEnabled` in JSON and known as the MDM key `skipApprovalsEnabled`.